**Q: Someone mentioned "thinking titles" in standup. What are they, and do I get them alongside the thinking summary?**

Thinking titles are short status lines that tell your users what Claude is working on while it thinks. Anthropic launched them in beta on December 21, 2026 for Claude 4 and later models. They come instead of the thinking summary, not alongside it.

Three things enable them on the Claude API:

1. The request is a streaming request.
2. It sends the `thinking-display-titles-2026-12-01` beta header.
3. It sets `thinking.display` to `"titles"`.

This fragment shows only the display setting from the request body:

```json
{
  "thinking": {
    "display": "titles"
  }
}
```